A mobile developer is writing up a redesign of a message composer. Reviewers need to see today's screen, which already ships, and the proposed one, which nobody has built. He wonders whether to redraw the current screen by hand.

The html-plan plugin gives him two elements. `doc-mock` shows real HTML in a frame, scaled to fit the column. `doc-shot` works the same way, but for a screenshot, which it takes from a `src` attribute:

```html
<doc-shot src="before.png"></doc-shot>
```

The plugin's blocks reference draws the line between them: use screenshots for UI that exists and mocks for UI that does not. So he captures the current composer as `before.png` and shows it with `doc-shot`, then writes the proposed composer as markup inside a `doc-mock`.